# Anatomy of a Data Pipeline: Zapier's Influencer Marketing Dashboard

Matt Brown, Senior Manager of Influencer Marketing at Zapier, advises new Claude Cowork users to stop spending it on five-minute tasks and to bring it the messy, technical problems they postponed because those seemed to need an engineer. He delegates inbox triage to Cowork (classification, drafts and archiving) along with multi-step jobs such as validating YouTube descriptions and submitting creator forms. He also used it to build a live dashboard on GitHub Pages, which he described in an Anthropic customer Q&A.

The pipeline begins with a Zapier Table in which every influencer investment occupies one row. Automated sources progressively enrich each row. A web scraper pulls current view counts, the Bitly API captures click-through data, and Zapier's Databricks warehouse supplies downstream conversion and product-upgrade metrics. A Zap then transforms the table into a JSON feed, which the dashboard's front end consumes.

Claude handled the end-to-end development, including chart design, JavaScript and HTML code generation, layout decisions and debugging. Brown's part in the loop was to review outputs, request changes and confirm each iteration before deployment. The finished dashboard updates daily and plots reach, views, clicks and conversions against quarterly goals.

Brown said the project started as a reporting gap and is now the system guiding investment decisions across the entire influencer program. In his words, it "moves the team from retrospective reporting to forward-looking guidance." That guidance covers which channels to double down on, which content performs best and where to reallocate budget.